**Q: Which Zoom OAuth permissions cover user data, and how do they differ?**

Three user scopes appear in the list of common scopes in the Zoom plugin's authentication-flows guide, found in Anthropic's knowledge-work-plugins repository. A scope is a named permission that an app requests through OAuth. `user:read` lets the app read a user profile. `user:read:admin` is an admin scope for reading all users. `user:write:admin`, also an admin scope, is for managing all users. An app that only reads a profile therefore fits `user:read`, one that reads every user fits `user:read:admin`, and one that manages every user fits `user:write:admin`.